An admin looking for the control over whether Claude can search the web and read linked pages should open Claude's Capabilities settings and check the Data sources group. An image in the changelog entry that Anthropic published on December 16, 2026 shows this layout with the control turned on. The control is the switch labeled Web search.